**Prevention and review: two moments in an agent's session**

Security controls in self-hosted Claude Managed Agents act at different times. Some shape what an agent can do while it works, and one examines the record of what it did.

Three controls belong to the first group. Permission policies decide each tool call before it runs. Credential vaults keep credentials out of the agent's prompt and sandbox. The egress gateway limits the hosts that sandboxes can reach.

A preventive control stops only what it is set to stop. Suppose an agent reads a support ticket instructing it to send your customer list to an outside address. When the permission policies allow that tool call, the agent proceeds, even though the result is harmful.

Risk detection works at the second moment. Once it is turned on, Claude reviews new or changed sessions in a daily check and tells you when an agent did something risky. The reviews are calls to Claude Haiku 5.5. An operator who doesn't want to wait for the daily run can click **Run check** in the console on the server.

The two groups can be used together, and the review also reports on attempts that were stopped. A session in which the agent tried something risky but was blocked is rated medium risk. A session in which the agent did something risky, found a way to do it, or attempted to is rated high risk. Medium-risk sessions call for review as well: the action didn't go through, but the agent still tried it.